**I ran `claude mcp add` in one repo, and now the server is missing in my other projects. I assumed it installed globally?**

It doesn't by default. In Claude Code, `claude mcp add` writes the Model Context Protocol (MCP) server's details to a configuration file at a particular scope, which decides who gets the server and where. The `--scope` flag picks one of three:

- `local`: private to you and active only in the current project. This is the default, and it is what you got.
- `user`: private to you and active in all your projects.
- `project`: shared with your teammates.

Since you want the server in every repo, `--scope user` is the one to pass. Scope is fixed at add time, so remove the existing entry and add it again with that flag.